While sketching a tool that sales reps will open inside Zoom, Hana gets stuck on two questions. How does her page talk to her company's server once it is running in Zoom, and which side should keep the tokens?

The architecture diagram for Zoom Apps in the partner-built Zoom plugin, in Anthropic's knowledge-work-plugins repository, answers both. A Zoom App's frontend runs in the Zoom client's embedded browser and reaches its own backend with an ordinary web request:

```javascript
fetch('/api/data')
```

The diagram shows that backend as Express/Node.js and gives it four responsibilities: OAuth token exchange, REST API calls, business logic and token storage. Hana's page uses the `@zoom/appssdk` SDK to talk to the Zoom client and `fetch` to talk to her server, and the server exchanges and stores the tokens.